**Worked example: answering four questions about Claude usage and data**

An operations lead at a company has both a Claude Console organization, where engineers build with the Claude API, and a Claude Enterprise organization, where staff use claude.ai. Four questions arrive in one week.

*"What is our API work consuming and costing?"* This concerns the Console organization. The lead opens the Claude Console's Usage page at platform.claude.com/spending/api-usage and its Cost page at platform.claude.com/spending/cost, which together report what the organization uses and spends.

*"How are employees using Claude?"* That belongs to the Enterprise side, where members work with chats, projects, and files. The Analytics dashboard at claude.ai/analytics shows how people use Claude. The Console organization has different contents: members, service accounts, Developer API keys, and workspaces.

*"Where does inference run for our API requests?"* For the Console organization, the relevant topic is data residency. It sets two things: the place where inference runs and the place where data is stored. How long Anthropic keeps data is a different subject, data retention, and zero data retention falls under it.

*"Where did last night's batch go?"* Inside the Console organization, every request to Claude runs in a single workspace, and any batch or file the request produces stays put there. The lead finds out which workspace the request ran in and looks for the batch in that one.